Linking cloud accounts in Anthropic's Verification Portal covers each AWS account or Google Cloud project that sends requests with user profile IDs to Amazon Bedrock or Claude Models on Google Cloud (Google managed). User profiles identify a platform's end customers to Anthropic. Link these accounts and projects only to the organization that creates the user profiles. The platform's own usage belongs in a separate account or project, and that one doesn't need a link.